A startup founder spots a mistake in the build plan just after the agent has begun working from it. He would like to halt the run rather than let it carry on with the wrong instructions.

Anthropic's riv2025-long-horizon-coding-agent-demo, an archived AWS re:Invent 2025 project that builds apps from GitHub issues, has a Makefile target for ending a running session. It needs the session ID, which appears in a comment on the GitHub issue. He can read the comments and then stop the session:

```bash
gh api repos/KBB99/riv2025-long-horizon-coding-agent-demo/issues/ISSUE_NUM/comments --jq '.[].body[:200]'
make stop-session SESSION_ID=<session-id-from-issue-comment>
```

`ISSUE_NUM` stands for the issue's number, and the repository path shown is the demo's own. The project's CLAUDE.md lists the stop command among its monitoring commands.